Each value's shape hints at where it belongs when you configure Workload Identity Federation (WIF) for the Claude API in a GitHub Actions job. An ID starting with `fdrl_` identifies the federation rule and goes in `ANTHROPIC_FEDERATION_RULE_ID`. One starting with `svac_` goes in `ANTHROPIC_SERVICE_ACCOUNT_ID`. A `wrkspc_` ID fills `ANTHROPIC_WORKSPACE_ID`, which you must set if the rule spans more than one workspace. The organization's UUID fills `ANTHROPIC_ORGANIZATION_ID`. A path like `/tmp/gha-jwt`, where GitHub's JWT is written, fills `ANTHROPIC_IDENTITY_TOKEN_FILE`. The Anthropic SDK picks all five up from the job environment.